# Design note: storing Compliance API local sessions in a table

A table that mirrors `GET /v1/compliance/apps/sessions/local` from the Claude Compliance API needs column choices that match what each field guarantees.

**Key.** Store `id` (prefixed `clls_`) as text without parsing it, since its format may change without notice. It is unique within the parent organization. `type` is `"compliance_local_session"`. Keep `organization_uuid` for the owning child organization, and make `workspace_id` (prefixed `wrkspc_`) nullable, because some sessions are attributed to no workspace.

**User.** Join on `user.id`, a tagged ID starting with `user_` for the user authenticated at the time of the session. It is always populated, so attribution survives account deletion or departure. `user.email_address` must be nullable: it is null after deletion, or once the user is no longer a member of an organization the key may read. The messages endpoint always returns it as null.

**Surface.** Make `product_surface` nullable free text rather than a closed enum. Null means that the surface was not recorded, and new values arrive as coverage expands.

| Product | Value |
|---|---|
| Cowork in Claude Desktop on the user's machine | `cowork` |
| Claude Code | `claude_code` |
| Claude Science | `claude_science` |
| Claude in Chrome's built-in chat | `claude_in_chrome` |
| Claude for Microsoft 365 | `office_agents/excel`, `office_agents/powerpoint`, `office_agents/word`, `office_agents/outlook` |
| Claude add-ins for Google | `office_agents/google_docs`, `office_agents/google_sheets`, `office_agents/google_slides` |
| Microsoft 365 or a Google add-in, app not identified | `office_agents` |

**Tags.** Treat `tags` as a replaceable key-to-value map describing the latest retained inference call. A change surfaces only after the session's next call. An empty map means that call had no tags (one made in a project, for instance) or that the organization's tags aren't served.